The local session detail and messages endpoints of the Claude Compliance API serve sessions that run on users' machines:

```text
GET /v1/compliance/apps/sessions/local/{session_id}
GET /v1/compliance/apps/sessions/local/{session_id}/messages
```

Both answer 404 with `Local session not found.` when the ID matches no local session readable through the API. The form of the ID matters as well: a value that is not a well-formed `clls_` identifier is rejected with 400 Bad Request instead of the 404.